Dmitri has spent a year on a Linux desktop client that uses the Zoom Video SDK. This week he is porting its custom messaging feature to the browser, and out of habit he types the method name he knows from the native code.

That name does not carry over. The feature is the command channel, which exchanges custom data between participants in one session, and the platforms fetch it differently. The Linux and Windows native SDKs use `getCmdChannel()`. The Web SDK uses `getCommandClient()` on the client object. The Zoom plugin's Web example in Anthropic's knowledge-work-plugins repository calls this the key difference from the native SDKs.

```javascript
await client.join(topic, jwt, userName);
const cmdClient = client.getCommandClient();
```

Dmitri should replace `getCmdChannel()` with `client.getCommandClient()` and place the call after `client.join()`, since the channel is not active before then.